**Q: New to Code in Claude Desktop. Claude started a dev server and generated some images. How do I stop the server, and can I look at media files without leaving the app?**

Both became possible in Claude Desktop v1.13576.0 (2026-06-16). That release added running dev servers to the Background tasks panel in Code, with one action to stop a server and another to open its preview.

It improved the Code file viewer as well. Images, video, and audio started to play inline instead of showing up as text. Automatic refresh covered a different set of file types: Markdown, CSV, and image files update in the viewer when Claude edits them. An image therefore both displays inline and refreshes after an edit.